An engineer maintaining a Claude plugin for a design app had two audiences. Freelancers signed up one at a time, while large companies wanted an administrator to switch the tool on for all staff. He asked whether he had to pick one approach.

He does not, because the two features work alongside each other. Sign in with Claude, in beta as of December 16, 2026, lets a user sign up for or sign in to a supported plugin with a Claude account. Auto-connect lets admins on Team and Enterprise connect plugins for everyone in their organization. Anthropic says that a plugin supporting both gains more reach, since connecting becomes easier for individuals and for organizations. In his case, the freelancers map to the sign-in option and the company rollouts map to auto-connect.